By default, a business that calls Claude on all three clouds can link up to 10 AWS accounts, 10 Google Cloud projects, and 10 Azure subscriptions to its Anthropic organization, because the count is per cloud. If the organization is linked with another one in Anthropic's Verification Portal, accounts from both count toward the same 10. Once a cloud's default number of linked cloud accounts is spent, the portal displays "Account limit reached".